**`thinking` and `redacted_thinking` blocks in kept turns**

`thinking` and `redacted_thinking` blocks are removed from an assistant turn before it is reinserted after a `compaction` block, the summary from the Claude API's threshold compaction beta. Text and tool blocks stay unchanged. An assistant turn left empty is dropped. In Python, for the last three entries of `messages`:

```python
preserved_messages = [
    {
        **message,
        "content": [
            block
            for block in message["content"]
            if block.type not in ("thinking", "redacted_thinking")
        ],
    }
    if message["role"] == "assistant"
    else message
    for message in messages[-3:]
]
preserved_messages = [message for message in preserved_messages if message["content"]]
```